**Q: I never know how to phrase requests to an AI. What kind of thing would I actually type when using the Build with WordPress plugin with Claude?**

Plain sentences about your goal are what the listing suggests. Build with WordPress, a plugin in the Claude plugin marketplace on claude.com, offers four example prompts:

- "I need a custom block that displays team member cards"
- "Help me plan a WooCommerce store for my bakery"
- "I want my site to feel more modern and clean"
- "Check my site for accessibility and performance issues"

The four cover different jobs: building a custom block, planning an online store, changing a site's look and checking a site for problems. They range from a specific feature request to a general wish about style.